A release manager has an automated job in Claude Code on the web and wants to change which GitHub repository sets it off. Last time she edited it, she met two repository dropdowns, one under the other, and was unsure which to use.

She is editing the GitHub trigger of a scheduled task. Claude Code 2.1.336, released on December 3, 2026, simplified that form in Claude Code on the web. The trigger's repository menu puts the task's own repositories at the top of its list, and this replaced the second menu that could show up below it.

To make her change, she edits the scheduled task's GitHub trigger, opens the repository menu, and looks among the first entries for the repositories that belong to the task.